**Q: Can I see which API key or model is burning our Claude tokens?**

You can. The Usage & Cost Admin API tracks Claude API usage across models, workspaces and API keys, and its Messages Usage API endpoint supplies token-level data with flexible grouping.

Token consumption is broken down by kind: uncached input, output, cache creation (tokens cached for reuse) and cache reads (previously cached tokens reused). Because cached and uncached input are reported separately, you can also analyze cache efficiency. The Claude Cookbook's Python example calculates it as cache reads divided by all input tokens, meaning uncached input plus cache creation plus cache reads.

Server tool usage is included as well, such as the count of web search requests. Access requires an Admin API key from the Claude Console.